**Worked example: reading a parent organization settings update**

Suppose the Compliance API endpoint `GET /v1/compliance/activities` returns the activity below. The `actor` object and the optional common fields are omitted here, and the names and domains are illustrative.

```json
{
  "type": "parent_organization_settings_updated",
  "parent_organization_id": "parent_org_01HX...",
  "updates": [
    {
      "type": "name",
      "previous_value": "Example Holdings",
      "current_value": "Example Group"
    },
    {
      "type": "microsoft_login_domains",
      "previous_value": ["example.com"],
      "current_value": ["example.com", "example.org"]
    }
  ]
}
```

Start with `parent_organization_id`, which identifies whose settings were updated. Then walk through `updates`. This update holds two of the four possible kinds, `Name` and `MicrosoftLoginDomains`; the others are `ClaudeForIntuneBrowserSSOEnabled` and `ComplianceKeysDisabled`.

In every entry, `previous_value` is the state immediately before the change and `current_value` is the state immediately after. The `name` entry uses strings and shows that the parent was renamed from "Example Holdings" to "Example Group".

The `microsoft_login_domains` entry concerns the parent's verified email domains for which Microsoft sign-in is enabled. Its values are optional arrays of strings, so Python code should allow for their absence:

```python
before = set(update.get("previous_value", []))
after = set(update.get("current_value", []))
added, removed = after - before, before - after
```

Here `added` contains `example.org` and `removed` is empty.

Admin roles aren't among the four kinds of setting change. A parent-organization admin role that was granted or changed appears as a separate activity, `parent_organization_member_updated`, where `user_id` is the user whose role was set and `role` is the role that user now holds on the parent organization.